"The more consistency we have, the better our agents work" was a finding from an effort first aimed at human productivity. Because Claude draws inspiration from other pieces of code in the repositories, code written ten different ways leaves it more confused, according to the speaker, who specified no Claude version. The effort was Spotify's standardization of code bases, tools and frameworks, and the speaker was Niklas Gustavsson in his Office Hours conversation with Boris Cherny of Anthropic.